Assuming that lists grow at the end, a developer at a museum ticketing vendor takes the last element of the key array as today's signer. The weekly report then names the wrong key.

The `log_keys` array from `GET /v1/compliance/transparency_log/keys`, part of the beta Access Transparency transparency log in the Compliance API, has a defined order. ECDSA keys come first, followed by keys of other algorithms. Within each algorithm, the key that signs new checkpoints (the log's signed statements) leads, and the rest follow, newest first. The array is never empty. To find the current signer for each algorithm, keep the first entry seen for it, as this Python does with the parsed response `key_set`:

```python
current = {}
for key in key_set["log_keys"]:
    current.setdefault(key["algorithm"], key)
```

`current["ecdsa_p256_sha256"]` is then the ECDSA key that signs new checkpoints. Any other algorithm in the array, such as `ml_dsa_65`, gets its own entry.